Dmitri, a backend developer, notices that Claude stops to ask before changing anything on GitHub. A colleague says she can approve once for a whole task, and a third teammate ran a task without being asked. Dmitri wonders whether his setup is broken.

All three experiences fit the GitHub connector in Claude Desktop on 3P (third-party). A person approves tools that change something per call. Outside Code, approval can also be given per task, which explains his colleague's case. In a task running in Auto mode, the safety check decides instead of the person.

These rules apply unless `toolPolicy`, the tool policy on the GitHub entry in `managedMcpServers`, says otherwise. If Dmitri wants different approval behavior, `toolPolicy` is the setting to raise with his administrator.